The `zoom-meeting-sdk-web-component-view` skill, part of the partner-built Zoom plugin in the anthropics/knowledge-work-plugins repository, shows how a React component listens to Zoom Meeting SDK Web Component View events. A `useEffect` with an empty dependency array returns early when `clientRef.current` is null, then subscribes two handlers with `on()`. Its cleanup passes those same functions to `off()`. Here `clientRef` holds the client made by `ZoomMtgEmbedded.createClient()`.

```tsx
useEffect(() => {
  if (!clientRef.current) return;
  
  const handleConnectionChange = (payload: any) => {
    if (payload.state === 'Connected') {
      setIsJoined(true);
    } else if (payload.state === 'Closed') {
      setIsJoined(false);
    }
  };

  const handleUserAdded = (payload: any) => {
    console.log('Users joined:', payload);
  };

  clientRef.current.on('connection-change', handleConnectionChange);
  clientRef.current.on('user-added', handleUserAdded);

  return () => {
    clientRef.current?.off('connection-change', handleConnectionChange);
    clientRef.current?.off('user-added', handleUserAdded);
  };
}, []);
```